The `AsyncAnthropic` class is the asynchronous counterpart of `Anthropic` in the Anthropic Python SDK. Both come from the same `anthropic` package, and both are clients for the Claude API. Placed side by side, the two constructor calls differ only in the class name:

```python
import anthropic

client = anthropic.Anthropic()
async_client = anthropic.AsyncAnthropic()
```

The second line is the one for async code.